**Moving through an overflowing list with the mouse**

To reach either end of a long Claude Code list without selecting anything, click the `↓ N more` or `↑ N more` row at its edge, which needs v2.1.286 or later. For finer movement in panels like `/mcp`, `/skills`, or `/plugin`'s Installed list, hover over the list so that a scrollbar appears, then drag its thumb or click its track (v2.1.281 and later). On bars with `↑` and `↓` arrows, from v2.1.286, a click moves a single row and holding continues the scroll. These controls are part of the CLI's fullscreen rendering research preview.